**Q: My tool loop is already running in the Anthropic TypeScript SDK and I want to slip in some extra context. Do I need to rebuild the messages array myself?**

No. The `BetaToolRunner` that `anthropic.beta.messages.toolRunner()` returns, which is the beta helper that runs a tool-use conversation for you, has a method for this: `pushMessages()`. It adds messages to the runner's conversation history. You can add a single message or several in one call, and each message goes in as its own argument:

```ts
runner.pushMessages(
  { role: 'user', content: 'Please also consider this information...' },
  { role: 'assistant', content: 'I understand, let me factor that in.' },
);
```

That call adds one user message and one assistant message to the history the runner keeps.